# Prompt audit checklist: reasoning instructions shared across Claude models

Teams often reuse one prompt for several Claude models. This audit looks at the lines that tell Claude how to reason and flags the ones to change.

**Long numbered procedures.** Find any place where the prompt dictates each reasoning step. On current models (Claude 4.6 and later, and Claude Haiku 4.5), try replacing the procedure with a general instruction like "think thoroughly." That wording often yields better reasoning, because Claude frequently finds an approach superior to the one a person would script.

**Verification lines.** An instruction of the form "Before you finish, verify your answer against [test criteria]" is worth keeping in general, particularly for coding and math tasks, where it reliably catches mistakes. Delete it from the Claude Opus 5 version of the prompt. Claude Opus 5 already checks its work well, and the instruction can push it into over-verification, which costs extra tokens and time.

**The word "think."** Check whether the prompt runs on Claude Opus 4.5 with thinking off, where thinking is the feature that lets Claude reason in dedicated blocks. In that configuration the model is especially sensitive to "think" and related forms. Try substituting "consider," "evaluate," or "reason through."

| Target | Change to make |
| --- | --- |
| Claude Opus 5 | Remove self-check instructions |
| Claude Opus 4.5, thinking off | Try another verb in place of "think" |
| Current models generally | Favor general direction over a scripted plan |